**Do I need to create `/etc/agent-proxy/agent-proxy-key` myself? And do I redo that whenever I rotate the key?**

You create it once, before you issue the key for the first time. On the VM that runs the self-hosted Agent Proxy (public beta, for Claude Code self-hosted runners), this command makes an empty file at mode 600, owned by the `agent-proxy` account and group:

```bash
sudo install -m 600 -o agent-proxy -g agent-proxy /dev/null /etc/agent-proxy/agent-proxy-key
```

The path has to match the one that the proxy's systemd unit names in `SELF_HOSTED_AGENT_PROXY_KEY_FILE`.

When you replace a key, skip this command. It copies `/dev/null` to that path, so it empties a file that already exists, which would wipe the key stored there.